A general counsel at a software company reads an analysis of a proposed engineer that comes back as a close call, and a hiring manager is pressing to start on Monday without paying an outside firm. The `worker-classification` skill in Anthropic's claude-for-legal employment-legal plugin states plainly that it does not substitute for outside counsel on close calls.

It names three situations that should always get a human review before the engagement starts: strict-test jurisdictions, contested prongs, and prior-audit situations. A contested prong is an element of a legal test that is heavily disputed in case law and sensitive to the facts. If the engineer's arrangement involves any one of the three, the skill's position is that review comes first and the start date follows it.